If streaming isn't available to your application, two other routes get past the `AnthropicError` that the Anthropic TypeScript SDK raises for long non-streaming Messages requests. The first is to stay within the limit by asking for a `max_tokens` of 21,333 or below. The second is to switch the check off, which is appropriate only when both streaming and a smaller `max_tokens` are ruled out. Switching it off takes a `timeout` setting of any size, given to the client or passed as an option on the request.